**Rust plus refusal fallback on Claude: did I clone the repo wrong?**

*Searched my clone of `anthropic-sdk-rust` for a refusal-fallback sample. Nothing. The `examples/` folder is there, though.*

Your clone is fine. Rust is the one Anthropic SDK whose repository doesn't ship the refusal-fallback / `fallbacks` examples. The Python, TypeScript, Java, Go, Ruby, C# and PHP repositories all include them, covering client-side middleware registration, fallback state and the server-side `fallbacks` param.

The gap is limited to that set of examples. The repository at `https://github.com/anthropics/anthropic-sdk-rust` still has other runnable programs under `examples/`, and those remain the place to look for exact Rust syntax on the topics they cover.